**Q: Once Claude has written spec.md, can I get rid of intent.md? It feels redundant at that point.**

Keep it. Claude Academy's AI-native SDLC playbook has you commit `spec.md` alongside `intent.md`, because the two files record different things. `intent.md` holds what was asked for, while `spec.md`, the requirements and design spec that Claude produces from it, holds what was decided. The pair together is the record of the change.

The playbook's insurance example shows the difference. The intent asks for customers to see the status of a claim in the portal and sets constraints such as existing authentication only. The spec records the decisions, including a new `GET /claims/{id}/status` endpoint behind the gateway JWT.